**Q: I thought the Enterprise user analytics only covered chat and Claude Code. Can I see Claude Design or Claude Science usage too?**

Both have their own objects on each row of the Claude API's List User Activity endpoint, `GET /v1/organizations/analytics/users`. In its example response, Claude Design activity sits in `design_metrics` with four fields: `distinct_projects_created_count`, `distinct_projects_used_count`, `distinct_session_count` and `message_count`. Claude Science activity sits in `science_metrics` with five: `delegation_count`, `distinct_session_count`, `message_count`, `remote_compute_job_count` and `skills_used_count`. To read them, your organization must be on a Claude Enterprise plan and your API key must have the `read:analytics` scope.